**Is there a switch for whether the memory text comes back in the response? Sometimes I only want the metadata.**

Yes. The Claude API's beta memory endpoints take an optional query parameter named `view`, of type `BetaManagedAgentsMemoryView`. It decides whether a `memory` or `memory_version` in the response carries its `content`, meaning the text of the document. With `view=full` the content is included, and with `view=basic` the `content` field of a memory is `null`. For a metadata-only read on Retrieve a Memory, add it to the URL:

```
GET /v1/memory_stores/{memory_store_id}/memories/{memory_id}?view=basic
```

Leaving `view` off a retrieve call gives you `full`.